**Q: Our team notes which Claude Code build ships inside each Claude Desktop release. Half of us are on v4.29.0 and half on v4.4212.0. I assume the newer app carries a newer Claude Code?**

It doesn't. Claude Desktop v4.29.0, released on 2026-10-27, and Claude Desktop v4.4212.0, released on 2026-10-29, both bundled Claude Code version 2.1.309. The jump in the app's version number between those two releases came with no change to the bundled Claude Code version, so both halves of your team have 2.1.309 inside the app. The bundled version moved with Claude Desktop v4.16336.0 on 2026-11-03, which included Claude Code 2.1.317.